# Four wrong assumptions about the local MCP tunnel

Newcomers to MCP tunnels on Claude Platform, which are in research preview, often bring expectations that the Docker Compose quickstart does not share.

**"Claude needs an open port to reach my server."** The quickstart's `docker-compose.yaml` has no port publishing at all. None of `mcp-proxy`, `cloudflared` or `hello-mcp` exposes a port on the host, and each one is set to `restart: unless-stopped`. Claude still reaches the sample server at `https://echo.<your-tunnel-domain>/mcp` while nothing listens on a public port.

**"`localhost:8080` in the cloudflared command must be a typo."** It is intended. The proxy's configuration sets `listen_addr: ":8080"`, and the `cloudflared` service is joined to the proxy's network:

```yaml
cloudflared:
  command: tunnel --no-autoupdate run --url http://localhost:8080
  network_mode: "service:mcp-proxy"
```

The port in `--url` is the same 8080 that the proxy listens on.

**"Needs vault means the test cannot run."** When you add the tunnel to an agent in a Claude Console session, the MCP server card may show **Connect** or **Needs vault**. The sample server requires no authentication, so you can ignore either label for it. Send "Use the hello tool to greet tunnel." and look for a tool call followed by its result. That result confirms the tunnel from end to end.

**"The quickstart stack is the production setup."** It uses manual credential provisioning as the shortest path for local testing. Production has two separate routes. Helm gives a Kubernetes deployment with automatic credential management. Docker Compose gives a hardened single-host deployment, and it can be used with or without programmatic access.